An approval on the **Recently blocked** tab of `/permissions` in Claude Code's terminal interface lets Claude retry a blocked action, but it adds no permission rule. In auto mode, where a classifier checks tool calls, the retried action passes through the check again and can be blocked a second time. If you want the command let through from then on, add an `allow` rule.